# Design note: a cleanup job for finished project channels

**Context.** A team gives every project its own Slack channel and uses Claude Tag, the feature in which Claude answers in a thread when mentioned. It wants a scheduled job, built on the Claude Tag API, that keeps channel settings aligned with version control and removes channels from Claude Tag when projects end. The API is in beta and each request needs the `experimental-claude-tag-2026-10-21` header.

**Eligibility.** The team belongs to a Claude Enterprise organization, the only kind that can use this API. The job's settings writes also depend on the organization's configuration. Under a restricted compliance configuration (zero data retention is one), nothing other than `GET` and `DELETE` requests can be sent, so anyone reusing this design elsewhere should check that point first.

**Decision 1: a person approves each removal.** Removing a channel from Claude Tag erases the channel's memory and sessions for good. A mistaken entry on the finished-projects list would therefore cause a loss that cannot be reversed. The job only proposes candidates, and the project lead confirms each before removal runs.

**Decision 2: use read-only mode and still audit.** Settings stored by the job can be displaced by a later edit in Slack or claude.ai, because the newest change wins regardless of origin. Claude Tag read-only mode removes most of that exposure. Since its coverage is most manual changes and not all of them, the job also compares each channel's stored `settings` with the version-controlled values and reports differences.